A reliability engineer browsing a kit for running on-call with Claude opens an incident thread about delayed webhooks and wonders whether the outage really happened. It did not. INC-2044, at `test-fixtures/corpus/threads/INC-2044.md` in Anthropic's oncall-kit GitHub repository, is labeled "FICTIONAL — test fixture" and dated 2026-05-20.

In the invented thread, Mel Ortiz reports at 10:17 that code-host webhooks are delayed org-wide and that the provider's status page shows an incident on their side. At 12:05 Mel calls it over, because merges are flowing again and the channel has been quiet for two hours. At 16:20 the problem is back, this time in webhook delivery, since the provider's delivery pipe degraded separately from merges. Ninety minutes after the relapse, Mel reports that the provider resolved both.